**Worked example: matching requests to Zite plugin tools in Claude**

The Claude marketplace listing for the Zite plugin says that it helps users inspect, query, analyze and update their private Zite workspace data through Claude, including databases, tables, fields, records and aggregations. This example follows a user with an orders table in Zite and pairs each request with the tool whose name fits it.

1. **Inspect.** The user asks how the orders table is structured. The matching table tool is `get_table_schema`.
2. **Query.** Next comes a request to see certain orders, which points to `query_records`. For one particular order, the fitting tool is `get_record`.
3. **Analyze.** A question about how many orders there are fits `count_records`, while a request for an aggregation over the orders fits `aggregate_records`. With `query_records` and `get_record`, these make up the plugin's four tools for reading and analyzing records.
4. **Update the fields.** To add a field to the table, the plugin offers `create_field`. Its two other field tools, `update_field` and `delete_field`, cover changing and removing a field.
5. **Update the tables.** If the user wants a second table for suppliers, the tool is `create_table`. Changing or removing a table falls to `update_table` or `delete_table`, which complete the set of four table tools along with `get_table_schema` and `create_table`.

The five steps touch all four verbs in the listing's description: inspect, query, analyze and update.